`context_management.edits` on a Claude Messages API message thread (an append-only conversation that the API stores) can hold the beta threshold compaction edit `compact_20260112` in a single permitted shape. `pause_after_compaction` is `true`, `instructions` is absent, and a `trigger` of your own is optional. Anything else returns a 400 error. Threads support this on the Claude API, Claude Platform on AWS, and Claude in Microsoft Foundry.

```json
{
  "edits": [
    {
      "type": "compact_20260112",
      "trigger": { "type": "input_tokens", "value": 100000 },
      "pause_after_compaction": true
    }
  ]
}
```